Kenji, a platform engineer at a Claude Enterprise organization, has his API key stored in an environment variable named `ANTHROPIC_API_KEY`. He is filling out a request in an HTTP client to look up one staff group and is unsure which header should carry the key.

He is calling the Claude API's Get RBAC Group endpoint, which fetches an RBAC Group by ID and is limited to Claude Enterprise organizations. Its documented example request sends the key as a bearer token: the `Authorization` header holds the word `Bearer`, a space, and then the key.

```bash
curl https://api.anthropic.com/v1/organizations/rbac_groups/$RBAC_GROUP_ID \
    -H 'anthropic-version: 2026-10-21' \
    -H "Authorization: Bearer $ANTHROPIC_API_KEY"
```

In his client, Kenji names the header `Authorization` and sets its value to `Bearer` followed by the contents of `ANTHROPIC_API_KEY`.